**Switching one feature off won't unlock the other**

A veterinary clinic's chat assistant needs long replies that can be continued after a cutoff, and follow-up questions tied to one running conversation. The developer deploys on Claude Models on Google Cloud (Google managed) and sketches two designs, guessing that the conversation feature only clashes with the continuation feature.

The first need matches Resumable Messages, which resumes a stopped turn with a token and is available on this platform in beta under the header `resumption-2026-10-08`. For the second, he had message threads in mind. Message threads aren't available on Claude Models on Google Cloud (Google managed) at all, whether Resumable Messages is enabled or not, so removing the beta header changes nothing.

He can keep Resumable Messages and design the assistant without message threads. Amazon Bedrock (`bedrock-mantle` and `bedrock-runtime`) has the same restriction, so moving there wouldn't help.